# Decision Guide: Which GPLv3 Rule Applies to Your Use of FFmpeg 7.0.2?

FFmpeg 7.0.2 appears under the GNU General Public License v3.0 (GPLv3) in `THIRD_PARTY_NOTICES.md` of the anthropics/skills repository. The license calls the Program, or a work based on it, a covered work. It uses "convey" for any propagation that enables other parties to make or receive copies.

**Are you conveying nothing?** Section 2 applies. You may make, run and propagate covered works that you do not convey, with no conditions, so long as your license otherwise remains in force.

**Do you plan to sublicense the work?** Section 2 does not allow it, and says that section 10 makes sublicensing unnecessary.

**Are you conveying a modified version as source code?** Section 5 applies, on top of section 4's terms for verbatim copies. The work needs prominent notices saying that you modified it, with a relevant date, and that it is released under GPLv3 and any conditions added under section 7. You must license the entire work, as a whole, to anyone who comes into possession of a copy, and packaging the parts differently does not change this.

**Are you passing on object code (a non-source form) that reached you with a written offer of source?** Subsection 6(c) lets you convey individual copies along with a copy of that offer. This route is open only occasionally and noncommercially, and only if the offer you received was in accord with subsection 6(b).

**Do you expect to invoke anti-circumvention law?** Under section 3, conveying a covered work waives your legal power to forbid circumvention of technological measures, to the extent the circumvention results from exercising rights under the license. No covered work is deemed part of an effective technological measure under laws that fulfill article 11 of the WIPO copyright treaty adopted on 20 December 1996, or under similar laws.